To read what a Claude API Skill is called and what it does, the October 14, 2025 Claude Cookbook tutorial looks up the skill's latest version. Skills are a beta feature that packages instructions and code, so the Anthropic Python SDK client must send `anthropic-beta: skills-2025-10-02`. A listed skill supplies `id` and `latest_version`, and passing both returns `name` and `description` from `client.beta.skills.versions.retrieve()`.

```python
from anthropic import Anthropic

client = Anthropic(api_key=API_KEY, default_headers={"anthropic-beta": "skills-2025-10-02"})
skill = client.beta.skills.list(source="anthropic").data[0]
version_info = client.beta.skills.versions.retrieve(skill_id=skill.id, version=skill.latest_version)
print(f"Name: {version_info.name}")
print(f"Description: {version_info.description}")
```